A customer orders a bracket much like one the plant made last year. The design engineer who owns the old CAD model is glad to see it reused for estimating but worries that it will be changed.

Anthropic's Claude for Manufacturing plugin handles this in its `rfq-to-quote` skill, which takes an inquiry through to a quote. Step 7 builds an internal estimating model, and path B is the route that starts from a prior part's model. For that path Claude loads `../design-space-explore/reference/adapt-prior-model.md`, whose procedure is to open the prior model, apply the changes, save the result as new and never overwrite the original.

If someone asks Claude to update the old model in place, the skill has it decline in one line, because the adapted model is always a new document. When no prior model is available, path B falls back to C2, building from the drawing.